Claude Code Action v1.0, according to the README of anthropics/claude-code-action, simplifies configuration while maintaining compatibility with most existing setups. The claim covers most setups, not all of them. Users coming from v0.x are pointed to the project's Migration Guide, which gives step-by-step instructions for updating their workflows to v1.0.